Deleting `speed: "fast"` and retrying is the usual way to drop from Claude fast mode to standard speed after a rate limit error, but one platform needs a different move. Where the deployment decides the speed, the retry has to target another deployment, one that serves the standard model instead of the model whose ID ends in `-fast`. That platform is Microsoft Foundry, where fast mode requests omit `speed` from the start.